**Collecting finished background calls in a Claude async tool loop (Python)**

*Several slow tools are running as futures in my Messages API loop. Must I block until all of them are done before I can build results?*

No. Suppose `running` is a dict mapping each `tool_use_id` to its future. Calling `futures.wait` with `return_when=futures.FIRST_COMPLETED` returns once one call finishes or the timeout of `seconds` passes. Then go through the dict and take every future that is done:

```python
from concurrent import futures

futures.wait(running.values(), timeout=seconds, return_when=futures.FIRST_COMPLETED)
for tool_use_id, future in list(running.items()):
    if not future.done():
        continue
    del running[tool_use_id]
    # Build the final tool_result for this tool_use_id here.
```

Each removed future gets its own final `tool_result` block, while unfinished calls stay in `running`. Anthropic's async tool loop tutorial wraps this logic in a function named `take_finished`.